**Q: For gifts, where is the commerce-agents shopping agent supposed to get details about the recipient? And could something saved about my sister get used for my dad?**

It should not be. The `search-discovery` skill in Anthropic's `anthropics/commerce-agents` repository states that "a fact saved about a different person does not transfer."

When an item is for someone else, the skill tells the shopping agent to take the recipient's age, interests, and the budget from three places: the request, the profile the agent was given, or a recall result (saved information retrieved) about this particular recipient.

If none of the three says who the recipient is, the agent has two options. It can ask the one question, or it can show a varied set and say that the recipient's tastes are unknown.